**Annotating `name` and `input` in a TypeScript desktop driver**

Two arguments need type annotations when a TypeScript driver for Claude's computer use tool replaces `execute`: one called `name` and one called `input`. The driver extends the beta class `BetaAbstractComputerToolset20260801`, which is imported from `@anthropic-ai/sdk/helpers/beta/toolsets`, but these two annotations are found in a different module. Use `BetaComputerMemberName` for the first argument and `BetaComputerMemberInput` for the second.

```typescript
import { BetaAbstractComputerToolset20260801 } from "@anthropic-ai/sdk/helpers/beta/toolsets";
import type {
  BetaComputerMemberName,
  BetaComputerMemberInput
} from "@anthropic-ai/sdk/resources/beta";
```